# How to run your first workflow in Claude Code with `/deep-research`

A dynamic workflow is a script that coordinates many subagents (workers Claude spawns) in the background. Claude Code includes one called `/deep-research`, which investigates a question across many sources and requires the WebSearch tool to be available. Running it is the quickest way to see a workflow in action.

**Before you start.** Dynamic workflows work on every paid plan, with Anthropic API access, and on Amazon Bedrock, Google Cloud's Agent Platform, and Microsoft Foundry. If your plan is Pro, open `/config` and turn them on from the Dynamic workflows row.

1. **Start the run.** Type the command followed by your question:

   ```text
   /deep-research What changed in the Node.js permission model between v20 and v22?
   ```

2. **Allow it.** Claude Code asks whether to allow the workflow, and selecting **Yes** continues. The exact prompt you see depends on your permission mode.

3. **Open the progress view.** The run starts in the background, and this command shows it:

   ```text
   /workflows
   ```

   Should a list of runs appear instead, select the one you just started and press Enter. Each phase is displayed with its agent count. Drill into a phase to see its agents and what each of them found.

4. **Check the summary line if you prefer.** During the run, the task panel below the input box carries a one-line progress summary. Press the down arrow to focus it, then press Enter to expand it.

5. **Read the result.** Once the run finishes, a single cited report appears in your session, in place of a turn-by-turn transcript.